**Our meetings always run over, so I'd like an agenda timer inside Zoom. How does the Zoom plugin's sample handle timing?**

The meeting timer/agenda sample in the Zoom plugin's In-Meeting Apps guide (Anthropic's knowledge-work-plugins repository) is a `MeetingTimer` class that configures two capabilities, `getMeetingContext` and `shareApp`. Each agenda item has a title and a duration in minutes, such as `{ title: 'Intro', duration: 5 }`, plus a status of `'pending'`, `'active'` or `'completed'`. Its `tick()` method runs every second, broadcasts the state, and raises an alert when the item's elapsed time reaches its duration:

```javascript
if (elapsed >= item.duration) {
  this.alertTimeUp();
}

this.broadcastState();
setTimeout(() => this.tick(), 1000);
```

In the sample, `alertTimeUp()` adds the `warning` class to the `timer` element.